**I never added my service account to the default workspace, yet the Claude API gives me a membership record for it there. Where did that come from?**

You are seeing the implicit membership. For the default workspace, the Get Service Account Workspace Member endpoint (`GET /v1/organizations/workspaces/{workspace_id}/service_accounts/{service_account_id}`, in the Claude API's beta organization API) returns an implicit membership when no explicit one exists. The record marks this with:

```json
"implicit": true
```

If the service account was explicitly added to the default workspace, the endpoint returns that explicit membership instead, with the role that was assigned to it in `workspace_role`. A record for the default workspace therefore doesn't prove that someone added the account, so check `implicit`. The call requires an OAuth access token with the `org:admin` scope; Admin API keys are not accepted.